# Quick Reference: Snowflake Notes in the ShopCo Example Skill

ShopCo is a fictional e-commerce company that runs on Snowflake. It appears in `references/example-output.md`, the sample output of the `data-context-extractor` skill in the `data` plugin of Anthropic's repository anthropics/knowledge-work-plugins. The sample shows how a generated skill looks after the bootstrap process, and its `SKILL.md` opens its body with notes on the Snowflake SQL dialect. The notes cover four topics.

**Naming tables and columns.** A table is written as database, schema and table joined by dots, following the pattern `SHOPCO_DW.SCHEMA.TABLE`. A case-sensitive name goes in double quotes, as in `"Column_Name"`.

**Dividing safely.** Two functions are listed for safe division, and the example tells them apart by what they return:

| Function | Return value given in the example |
|---|---|
| `DIV0(a, b)` | 0 |
| `DIV0NULL(a, b)` | NULL |

**Working with dates.** Three date functions appear, each with sample arguments:

```sql
DATE_TRUNC('MONTH', date_col)
DATEADD(DAY, -1, date_col)
DATEDIFF(DAY, start_date, end_date)
```

In these samples the unit is a quoted string for `DATE_TRUNC` and an unquoted word for `DATEADD` and `DATEDIFF`.

**Dropping a column.** To select everything except one column, the notes give this form:

```sql
SELECT * EXCLUDE (column_to_exclude)
```

The example's own queries follow these conventions. One of them reads from `SHOPCO_DW.CORE.FCT_ORDERS`, groups orders with `DATE_TRUNC('DAY', order_timestamp)`, and limits the window with `DATEADD(DAY, -30, CURRENT_DATE())`.